A Claude Code plugin leaves the user's configuration in place, and its components run alongside the user's own. Hooks stack: if a plugin has a PreToolUse hook and the user has one too, both fire, and neither replaces the other. This is a reason to read a plugin's details before installing it. Skills, agents and commands are handled differently. They are namespaced under the plugin's name, so they never clash with the ones the user already has.